**Credential kind** is the Enterprise Admin Console setting that selects how Claude Desktop on 3P gets Google credentials for Claude Models on Google Cloud (Anthropic managed). Set it and its fields the way you did when testing in the app. With gcloud sign-in, **GCP credentials file path** must be empty. With a credentials file, the path you enter must exist on every device. When a helper script, an executable that prints a Google access token, runs on both macOS and Windows devices, enter the Windows path in **Helper script (Windows)**.